**Q: I thought Claude Code managed settings were one config for the entire company. Why does the API mention groups?**

Organization-wide is only one of two modes. The Claude Code Managed Settings API, in beta, controls whether managed settings apply organization-wide or by group. It also handles the group order, each group's own settings, and the default settings for everyone else.

On an Enterprise Admin API key, `read:claude_code_managed_settings` shows all of that, including which mode is in effect, and `write:claude_code_managed_settings` changes it. If your company has several linked organizations, keep the reach in mind: both scopes act only on the organization you create the key in.